Nobody at an online furniture marketplace ever typed a Helm install command, because Argo CD deploys everything. Now one cluster's copy of the stack that lets Claude see order status has to go, and the uninstall line in the runbook doesn't match their tooling.

For a Claude Enterprise MCP tunnel install managed by Argo CD or `kubectl apply`, scale down and wait as on Helm, but leave out `helm uninstall`. On Argo CD, turn off automated sync first.

```bash
kubectl -n mcp-tunnel scale deployment/mcp-tunnel --replicas=0
kubectl -n mcp-tunnel wait --for=delete pod --timeout=330s \
  -l app.kubernetes.io/instance=mcp-tunnel,app.kubernetes.io/component=gateway
```

Use the install's own cluster context and name. Once the pods are gone, finish with the tool that owns the install. On Argo CD, delete this install's Application. With `kubectl apply`, delete the resources in this install's manifests from the cluster.